**When Anthropic studied real Claude.ai chats for its AI Fluency Index, could anyone be identified from the results?**

No personally identifiable information appears in the analysis. The AI Fluency Index, an Anthropic Education Report originally published on February 23, 2026, measured 11 observable behaviors that Anthropic takes to represent skilled human-AI collaboration. To examine 9,830 anonymized, multi-turn conversations on Claude.ai, the researchers used Anthropic's privacy-preserving analysis tool, because they treat protecting user privacy as paramount when researching how people use AI models. The findings are reported as aggregate rates, for example the share of conversations that showed iteration and refinement on a given day.